**I'm new to sales and have a call with someone I've never met. Can the Humantic AI plugin for Claude tell me anything about how to handle this person?**

The skill for that is `buyer-read`, one of seven sales skills in the Humantic AI plugin made by Humantic AI, Inc. According to the plugin's listing, it works out how one specific person communicates, what drives them and how to approach them, and it does this before you reach out, call or pitch. It is meant for moments when a seller says "who is this person" or "how should I approach them". Its focus is a single individual, so it matches a first call with one contact.